Staff at an orchard cooperative are asking when they can start using the internal crop-notes assistant with real documents. The developer saved the workspace settings a while ago and sees no error, but a clean save isn't the go-ahead.

On Claude Platform on AWS, Enterprise Frontier Safeguards (EFS, in beta) sends Sealed Safety Data (encrypted prompts, responses and model reasoning) to your bucket once the selection takes effect. Before then it might go to Anthropic-managed storage.

Send only test requests with no sensitive data, and watch the bucket chosen under **Sealed Safety Data storage** for a first new object under `slab/` or `safeguards-data/slab/`. Then wait 10 more minutes. If another workspace already sends data to that bucket, new objects don't show that the change took effect, so ask your Anthropic account team before sending real traffic.